The AWS region determines where Claude Code sends requests for Claude Platform on AWS. Claude Code works out the region following the precedence rules it uses for Amazon Bedrock and inserts it into `https://aws-external-anthropic.{region}.api.aws`, so `us-east-1` yields `https://aws-external-anthropic.us-east-1.api.aws`. To supply the URL directly in place of the computed one, set the environment variable `ANTHROPIC_AWS_BASE_URL`.